After a planning call, a product manager wants a rough working version of an idea, while his colleague in client services needs a deck for a pitch. Notion's agent orchestration, built on Claude Managed Agents, covers both, according to Anthropic's case study. For engineering teams the use is prototyping, in three steps: a product manager records a meeting note, Notion transcribes it into action items, and Claude writes the code. For non-technical teams, Claude generates client deliverables such as presentations, brand strategy decks and sample websites. The artifacts, meaning the finished files and outputs, span several formats, including code, PowerPoints, PDFs and websites. The product manager would therefore start by recording the meeting in Notion, and his colleague could delegate the pitch presentation as a task.